**"Standard investigation" instruction in the Cost Optimization system prompt**

The system prompt of the claims agent in the Claude Cookbook's Cost Optimization guide divides tool calls into mandatory and conditional ones. Four lookups are required on every claim: the claim record, the policy, the policyholder's claim history and the fraud-indicator score from SIU, the insurer's fraud unit. The estimate, photos and additional documents are to be fetched only if the decision depends on them. The wording given to Claude is:

```
Standard investigation on every claim: retrieve the claim record, the policy, the policyholder's claim history, and the SIU fraud-indicator score before deciding; pull the estimate, photos, or additional documents only when the decision turns on them.
```